Merch Maker, a plugin on the Claude marketplace, starts from a request the user types in the chat. According to its listing, the request can be something like shirts for a team, hoodies for an event or a gift with a logo. The plugin then suggests products, reads the user's brand from their website or from a logo they upload, and prepares design options on real products. Each of those design options comes with a price.